A resource control policy in AWS is worth checking when an AWS account won't verify in Claude Platform's Verification Portal. Such a policy can stop principals outside your AWS organization from assuming roles. When linking shows “Couldn’t verify access”, start with the likely causes that the portal displays under the message. If none of them matches your case, ask your AWS admins whether a resource control policy imposes that restriction.